**If `eu-west` is healthy, does `apac` still get pinged?**

*Ops developer:* Each health check is a call my app has to service. Given a list of endpoints, will a script written by Claude always run through all of them?

*Answer:* It doesn't have to. Programmatic tool calling on the Claude API (code execution `code_execution_20260120` or later, on supported models such as `claude-opus-5-6`) allows early termination, where the code quits once the goal is met:

```python
endpoints = ["us-east", "eu-west", "apac"]
for endpoint in endpoints:
    status = await check_health({"endpoint": endpoint})
    if status == "healthy":
        print(f"Found healthy endpoint: {endpoint}")
        break  # Stop early, don't check remaining
```

In this Python loop, a `"healthy"` status from `eu-west` prints that endpoint and triggers `break`, so `check_health` is never called for `apac`.